**Q: Live artifacts used to ask permission before calling Claude. Ours don't anymore. Is that a bug, and who pays for those calls?**

It was a deliberate change. In Claude Desktop v19.56994.1, released December 22, 2026, live artifacts in third-party (3P) deployments changed so that a page no longer asks before it first uses Claude. The page's requests count toward your organization's usage. They aren't unlimited, because the app still limits how many requests a page sends.

An admin who wants to stop artifacts from using Claude sets `artifactsClaudeEnabled` to `false`.